**Q: Where is the option to pop a video out into a small floating window in Claude Desktop's built-in browser? I'm sure I used it before.**

It's gone. That feature is called picture-in-picture, and Claude Desktop v7.37095.0 (2026-11-24) removed it for videos in pages shown in the app. The removal wasn't limited to one view: it covered pages that the app displays, and the built-in browser was named as one of them.

The release notes listed the removal among the General changes rather than under Code, Cowork or third-party deployments. If you remember using picture-in-picture in Claude Desktop, it was likely on a version earlier than v7.37095.0.